An embroiderer stitches babies' names onto blankets, and a finished name is hard to undo. Some of her Etsy buyers leave the name field empty, some write something ambiguous, and some type more than will fit. She wants to catch these before threading the machine.

Order Management for Etsy, a plugin in the Claude marketplace, has a skill for this called `check-personalization`. Personalization is the custom text a buyer asks to have on the item. The skill checks that text in open Etsy orders before the items are made and finds what is missing, unclear or too long. It is meant for cases such as a seller who engraves, prints or embroiders names. The embroiderer would ask in chat for a check of her open orders and get the problem entries before production starts.